**My agent uses adaptive thinking on the Claude API. How can I get it to reason more, or less, and tell whether the change did anything?**

Adjust effort, the setting to change when you want a different amount of thinking, and then compare token counts. For each turn, total `usage.output_tokens` and `usage.output_tokens_details.thinking_tokens` over all of its requests. Record those totals, change effort, run the questions again, and set the new numbers beside the old ones.

Use the counts for this comparison, not the printed reasoning. With `thinking={"type": "adaptive", "display": "summarized"}`, the thinking blocks contain summaries, which don't reveal what the thinking cost.